**Q: I'm fairly new to APIs. My understanding is that Zoom's GraphQL API is stricter about types but takes longer to learn than REST. Is that fair?**

That matches the comparison in the GraphQL reference of the Zoom plugin, a partner-built plugin in Anthropic's knowledge-work-plugins repository. For the Zoom REST API, a schema is optional and takes the form of OpenAPI. For the beta Zoom GraphQL API, the schema is mandatory and strongly typed. You can see the typing in the example queries, where variables carry declared types such as `$userId: ID!` or `$from: DateTime!`. On ease of learning, the same reference rates the learning curve as lower for REST and higher for GraphQL.